Tomás runs integrations for a design studio. A calendar provider has issued a new long-lived token for renewing access, and the list of permissions he once saved for those renewals should no longer be sent.

Both changes fit in one call to Update a Credential, a beta endpoint of the Claude API at `POST /v1/vaults/{vault_id}/credentials/{credential_id}`. For an MCP OAuth credential stored in a vault, the `auth.refresh` object holds the refresh token configuration and accepts three optional fields. `refresh_token` (1 to 8192 characters) replaces the stored refresh token. `scope` (up to 8192 characters) sets the new OAuth scope for refresh requests, and an empty string clears the stored scope. `token_endpoint_auth` updates the authentication parameters for the token endpoint.

```json
{
  "auth": {
    "type": "mcp_oauth",
    "refresh": {"refresh_token": "new-refresh-token", "scope": ""}
  }
}
```